An operations analyst named Mei asks Claude for patterns that pick ticket numbers out of log lines. Reading a dense regular expression by eye, she cannot tell whether a parenthesis is unbalanced, and she wants her prompt tests to catch that for her.

In Claude Academy's "Claude with Google Cloud's Vertex AI" course, code-based grading checks a regex by compiling it. The validator uses Python's `re` module and treats `re.error` as the sign of invalid syntax:

```python
import re

def validate_regex(text):
    try:
        re.compile(text.strip())
        return 10
    except re.error:
        return 0
```

A pattern that compiles gets 10, and one that triggers `re.error` gets 0. This function is the regex member of a set of three validators, alongside those for JSON and Python. It tells Mei that a pattern is syntactically valid, while a model grader judges whether the pattern actually answers her request.